Infrastructure engineers asked to deploy the containers for a Claude Enterprise MCP (Model Context Protocol) tunnel need tokens before they can begin. Those come from claude.ai, where the tunnel and its tokens are created at `https://claude.ai/admin-settings/tunnels` (**Organization settings > Tunnels**). Once the engineers have the stack running in their network, the work returns to claude.ai, and a connector gets added under **Organization settings > Connectors**. Both claude.ai steps are done by an Owner, a term that covers the Owner and Primary Owner roles.